**A template that puts quotes around everything**

Marco's configuration tool writes every value as a string, so the Claude Code policy he deploys to his logistics company came out like this:

```json
{
  "sandbox": {
    "enabled": "true"
  }
}
```

He wants to know whether the sandbox is on. In Claude Code v2.1.283 or later, it is: inside the `sandbox` block of managed settings (the policy an organization deploys to developers' machines), a Boolean key set to a quoted `"true"` or `"false"` counts as that Boolean. Marco gets no warning for it. Running `/status` shows a notice that asks him to remove the quotes.

He also wonders whether a garbled `failIfUnavailable` could lock everyone out. On those versions it can't. Claude Code drops an invalid `failIfUnavailable` value instead of reading it as `true`, so an unreadable value never stops sessions from starting across the fleet.